**`axt-verify` exit status `3` with `404` responses**

`axt-verify`, Anthropic's verifier for the Access Transparency transparency log (beta), is expected to exit `3` with `404` responses until Anthropic records your organization's first Access Transparency event. That event creates the log, and every transparency log endpoint returns `404` before it. Escalate if the `404` responses continue more than a few days after your Activity Feed first shows an Access Transparency event. This applies whether or not the event carries `transparency_log_leaf_index`, the field giving its index in the log.